People may be provisioned into Claude from OneLogin and then fail to log in. On an Enterprise plan or eligible Console organization with SCIM provisioning turned on, compare the email value that SAML sends for single sign-on with the one that SCIM sends. They are required to be identical, and both should draw on OneLogin's Email field for the person. A difference between them is called an SSO/SCIM email mismatch.